Fantasy-football managers ask an advice bot whom to start. The bot offers Claude a roster lookup that its own code runs (a client tool) and a tool that Claude runs internally (a server tool). Its code appends the league's scoring rules as text after each roster result, and now and then a 400 error names the server tool.

The failing responses share a pattern in the Claude API: a client `tool_use` block sits beside a `server_tool_use` block that has no result block yet. In that state, the user message must hold `tool_result` blocks and nothing else. Text after them ends the turn early, and when Claude called the server tool directly, the request fails with a 400 naming the unresolved tool.

The bot should check for an unanswered `server_tool_use` block, omit the scoring text when it finds one, and keep the same `tools` array.